**Q: How is the "Tokenomics on AWS" webinar structured?**

Anthropic and AWS built "Tokenomics on AWS: Control and optimize your Claude spend," scheduled for October 21, 2026, around two before-and-after cost comparisons. One deals with admin setup, spend controls and default model settings for three products on Amazon Bedrock: Claude Code, Claude Enterprise and Claude Desktop. The other is aimed at builders on the Claude API, who will see how an existing agent's cost per completed task is measured, how Claude Code is used to find savings, and how the cost is measured again afterward.